**How to contact a crisis helpline found through Claude**

Claude may point you to crisis helplines, which are free support services run by trained personnel such as volunteers, counselors, or people who have lived through similar situations. Most are open around the clock on every day of the year. You do not need to prepare anything, and you do not need to be in crisis: many people get in touch when they are stressed, lonely, or having a hard day.

1. **Find a service.** In the United States, call or text the 988 Suicide & Crisis Lifeline. For other countries, open claude.findahelpline.com, a directory of services worldwide that ThroughLine maintains.
2. **Choose a method.** Many helplines can be reached by phone, text, or online chat. Check what the service offers and pick whichever feels most comfortable.
3. **Start however you can.** There is no script, and an opening like "I'm not sure where to start" works fine.
4. **Let the responder guide you if you like.** They will ask questions to understand your situation and how best to support you. You remain in control of what you share and where the conversation goes.
5. **Share only what you are comfortable with.** You can stay anonymous, since there is no requirement to give your name or any identifying details.

The helpline service itself costs nothing, and the same is true of the digital safety plan from Koko that Claude may also show. Your carrier's standard phone or texting rates and data usage may still apply.

For a medical emergency, an active injury, or immediate physical danger, contact emergency services or go to the nearest emergency room.